A release manager at a software company ships code often and worries about flaws that nobody has discovered yet. He wants them caught before a release goes live.

CrowdStrike's Frontier AI Readiness and Resilience Service targets that stage. Anthropic's May 21, 2026 article on its cybersecurity partners says the service pairs Claude Opus with CrowdStrike's AI Red Team Services and proprietary agent frameworks. Together they continuously hunt for latent zero-days (undiscovered vulnerabilities) in customer applications, validate the findings, and accelerate remediation before new code reaches production. The article described CrowdStrike's platform as trusted by more than 60% of the Fortune 500.

Mark Manglicmot, Global VP of Consulting Services at CrowdStrike, said: "Frontier models like Anthropic's Claude Opus are giving defenders a capability advantage that didn't exist a year ago, pushing vulnerability management all the way to the left."